Every concert venue that buys a certain seating-planner product gets its own installation, run on servers that the venue's staff administer. The vendor worries about putting one company-wide Claude credential on machines it can't watch, since a single mistake there could run up charges for everyone.

Linked billing, part of Claude Platform OAuth, addresses this. Each customer that the vendor links comes with a credential of its own: an OAuth access token able to bill that customer and nobody else. It is intended for code you don't fully control that calls Claude for one customer, such as a single-tenant deployment or an agent's sandbox. If one venue's installation has a bug or leaks its token, only that venue can be billed.

Claude Platform OAuth is a Beta Service. Endpoints, parameters and behavior can change during the beta, and it might not be suitable for production use.